**One-time reminders in Claude Code**

A one-time reminder is a single-fire scheduled task that deletes itself after running. You create it by describing it in natural language rather than with `/loop`:

```text
remind me at 3pm to push the release branch
```

Claude pins the fire time to a specific minute and hour using a cron expression and confirms when it will fire. The task is session-scoped, and Claude Code can start a one-shot task early to keep many sessions from calling the API at the same moment.